**Where does the review warning go in an /oc-status draft, and does it go out with the email?**

It does not go out. The `/oc-status` skill, part of the litigation-legal plugin in Anthropic's claude-for-legal GitHub repository, drafts status-request emails to outside counsel and saves each one as a markdown file. It tells Claude to add a closing note, called the send gate, to every one of those drafts. The note sits immediately below the email body and above the run metadata. It is addressed to the reviewing attorney, not to the outside firm, so the skill says to strip it before the email is sent.